**Archive, pause, and delete actions that leave sessions running**

Archiving an agent in Claude Managed Agents (beta) does not stop the sessions it has running. The same holds for pausing a deployment, archiving a deployment, and archiving or deleting a vault or a credential. Each action affects its own resource, such as the schedule or the secret, and the running sessions continue. To stop them, send the `user.interrupt` event to each one separately.